To keep versions steady across a pharmacology team, Ingrid had deployed a setting that stopped their research app from looking for new releases by itself:

```toml
[update]
auto_update = false
```

In the Claude Science desktop app's config.toml, this key turns off the background check for updates. On a Mac where Claude Science opens in its own window, it requires version 0.1.69 or later. The key doesn't lift the minimum supported version that Anthropic may set, and below that floor Claude doesn't reply until the member updates. When Anthropic raised the floor, Ingrid's task was to tell members to update from inside Claude Science, which the key still allows. Her device management tool can push only copies she already has, because the app is no longer offered for download. Access ended on December 16, 2026 (January 8, 2027 for Enterprise), and Claude Science is now in Claude.